The SELECT BRIEF of `/math-proof:siege`, a skill in the math-proof Claude Code plugin, caps the size of the commit wave, the batch of queries asking workers for full rigorous proofs. The judge sub-agent may choose at most `{MAX_COMMIT}` routes. Choosing fewer is fine, since only routes with something concrete qualify. Each chosen route becomes its own query file in the run directory DIR, numbered in sequence: `DIR/r3_q1.md`, `DIR/r3_q2.md` and so on.